Users of a regex-builder plugin paste sample strings and ask for a pattern. The plugin calls Claude Opus 4.6, and now and then the pattern misses one of the very samples that the user supplied.

A self-check instruction addresses this. It is a line appended to the prompt that asks Claude to test its answer against stated criteria before finishing, and it catches errors reliably, especially in coding and math:

```text
Before you finish, verify your answer against every sample string
the user marked as "must match" and "must not match".
```

One model is an exception. If the plugin later moves to Claude Opus 5, the developer should delete that line. Claude Opus 5 verifies its work well without being told, and such instructions can cause over-verification on it, which adds tokens and latency.